**Q: If I configure the claude-tag-wif-gateway-sample to trust more than one issuer, I assume a key from issuer A can't validate a token claiming to come from issuer B. Am I right? And where do the keys come from?**

You are right. The sample gateway picks the key set using the token's `iss` claim, so a key published by one issuer never verifies a token that names another. For each accepted issuer, it reads the discovery document at `<issuer>/.well-known/openid-configuration` and fetches the signing keys from the `jwks_uri` named there. By default the only accepted issuer for Claude Tag tokens is `https://identity.anthropic.com/agents`. ES256 is the only signature algorithm the gateway accepts.